**Q: I've worked with XML for years, so I assume there's an official spec that my tag names have to match when I prompt Claude. Where is it?**

There is nothing to look up. Tag names in a prompt for Claude do not need to follow any official XML specification. The tags serve as delimiters, markers that separate one part of the prompt from another, and you are free to invent names that describe what they enclose. For a block of sales figures, `sales_records`, `data` and `records` are all valid choices:

```
<records>
{sales_records}
</records>
```

When deciding among your own names, keep in mind that the more specific ones generally work better with Claude than the generic ones.